Preventing a governance vacuum is the reason the Model Context Protocol (MCP) project lets its Core Maintainers choose new leadership once every Lead Maintainer is gone. Their choice has a 30-day limit, a length meant to be short enough for a prompt succession and long enough for deliberation. While the role is empty, the Core Maintainers govern by two-thirds vote, so that major decisions taken in that transitional period rest on wide agreement. This rationale appears in SEP-2085, "Governance Succession and Amendment Procedures", dated 2025-12-05.